A split transaction in QuickBooks is a single purchase divided across multiple categories. The QuickBooks reference of the month-end-prep skill, in Anthropic's small-business plugin, says that it appears as multiple rows with the same date and vendor but different amounts, and that such rows are not duplicates. Before flagging any duplicates, the skill tells Claude to group rows by `TxnID`, because rows that share an ID are splits of one transaction.